**The `com.anthropic.errors` package: status exceptions in Java**

`com.anthropic.errors` holds the exceptions that the Anthropic Java SDK throws for Claude API HTTP error statuses. `BadRequestException` means 400, `UnauthorizedException` 401, `PermissionDeniedException` 403, `NotFoundException` 404, `ConflictException` 409, `ContentTooLargeException` 413, `UnprocessableEntityException` 422, and `RateLimitException` 429. On the server side, `GatewayTimeoutException` means 504 and `OverloadedException` means 529. `InternalServerException` is broader: it catches every 5xx, such as 500, 504 and 529.

```java
try {
    // call the Claude API
} catch (com.anthropic.errors.OverloadedException e) {
    // 529
} catch (com.anthropic.errors.InternalServerException e) {
    // any other 5xx
}
```